Two agronomists at a seed supplier want to work on the same crop-advice agent. One pastes its ID into chat, and the other's request is answered as though no such agent existed.

Their self-hosted Claude Managed Agents server uses single sign-on, and both have the `user` role. Callers with `user` or `developer` see and change only the agents, skills, sessions, vaults, and memory stores that they created. Another person's resource is absent from lists, and a request for its ID gets the same answer as an unknown ID. Neither role can share a resource with another caller or a group.

Older resources are hidden in the same way: whatever was created with the server API key before single sign-on was turned on is invisible to both roles. The `admin` role and the server API key see and change everything.